**Q: Our task splits naturally into research, drafting and review. I figured Claude Managed Agents only does one agent at a time, so I'd have to glue three together myself. True?**

Not true: Claude Managed Agents supports multi-agent orchestration. It covers three things. Composition patterns are the ways of arranging several agents into one system. Sub-agent invocation is how an agent gets called as a sub-agent. Result handoff is how the output of that work is passed along. For a research, drafting and review pipeline, those map onto your design questions directly: how the agents are arranged, how each one is invoked, and how its results reach the next stage. Look at the built-in orchestration before writing your own glue code.